A school district's technology coordinator wants staff to keep pasting links for Claude to open, but doesn't want Claude running internet searches. He would also rather not edit JSON by hand. In Claude Desktop on third-party (3P), a switch covers exactly this case. He opens the **Capabilities** page of the Enterprise Admin Console and turns off **Web search**. The same switch is on the **Capabilities** page of the in-app configuration window in Claude Desktop 20.10192.0 or later.

Turning the switch off adds `WebSearch` to `disabledBuiltinTools`, the configuration list of built-in tools that the app removes, so the result matches writing that entry himself. Only Web Search, the tool that runs search-engine queries, is removed this way. Web Fetch, the tool that retrieves a given URL, isn't added to the list.